The "Ship Your First Managed Agent" dashboard starts with this command, and its chat panel shows which workshop parts are on:

```
streamlit run app.py
```

Inside the agent's container, the log is mounted at `/mnt/session/uploads/app.log`. The workshop was tested with `anthropic==0.116.0`. Its CLAUDE.md adds that if a call shape in a stub comment disagrees with a newer SDK, Claude Code should say so instead of guessing.